**Only a handful of our people should keep Claude on their phones. What's the setup for "block everyone except these five"?**

On an Enterprise plan, you restrict the majority and leave the five alone. A custom role can't loosen an organization-wide block, so the exception has to be built this way round:

1. Keep the organization's Mobile app restriction setting at No restriction.
2. Assign a custom role that carries a restriction to a group holding everyone other than the five.
3. On the Members page, change the role of each person in that group to Custom.

The five keep the Claude Mobile apps as long as none of their own custom roles has a restriction, because a single restricting role blocks a person.